A point on the screen is expressed as two numbers in the Claude Messages API computer toolset: first the pixels from the left edge (x), then the pixels from the top edge (y). The array has `minItems: 2` and `maxItems: 2`. The `scroll` action may leave it out, whereas `mouse_move` does not mark it optional. In both actions the field is called `coordinate`.

```
ComputerScrollInput
  coordinate: optional array of number or null

ComputerMouseMoveInput
  coordinate: array of number
```